**Decision guide: a Zoom meeting could not be created**

This guide applies to the Node.js orchestrator in the Zoom plugin's reference "Automatic Skill Chaining: REST API + Webhooks", a server that obtains an access token and creates meetings through the Zoom REST API. The right response to a failure depends on what came back.

**Did the orchestrator report `missing_host_user_id`?** Then the problem is configuration, and the meeting request was never sent to Zoom:

```js
const hostUserId = process.env.ZOOM_HOST_USER_ID;
if (!hostUserId) {
  return res.status(500).json({ error: 'missing_host_user_id', detail: 'Set ZOOM_HOST_USER_ID for S2S meeting creation' });
}
```

S2S stands for server-to-server. For that kind of meeting creation the reference makes `ZOOM_HOST_USER_ID` mandatory, and it says that `me` should not be relied on as the host identifier. Set the variable.

**Is the rest of the environment complete?** The full list has six entries: `ZOOM_ACCOUNT_ID`, `ZOOM_CLIENT_ID`, `ZOOM_CLIENT_SECRET`, `ZOOM_HOST_USER_ID`, `ZOOM_WEBHOOK_SECRET` and `PORT`. The first three feed the token request, which throws an error beginning `token_exchange_failed` when Zoom's response is not successful.

**Did Zoom answer `429` or a `5xx` status?** These are the responses that the reference says to retry, and the retries should use jitter, which randomizes the delay between attempts.

**Did Zoom answer with a `4xx` business error?** The reference's instruction is not to retry these blindly. Although `429` falls numerically in the `4xx` range, it is named separately as a retryable case. The orchestrator passes Zoom's status and response body back to its caller, so the error can be read before anything is sent again:

```js
if (!z.ok) return res.status(z.status).json(data);
```